`agent-creation-prompt.md`, titled "AI-Assisted Agent Generation Template", is an example file in the GitHub repository anthropics/claude-plugins-official. Its path is `plugins/plugin-dev/skills/agent-development/examples/agent-creation-prompt.md`, which places it in the examples folder of the agent-development skill inside the plugin-dev plugin, a toolkit for building Claude Code plugins. The file is a template for generating plugin agents by using Claude with the agent creation system prompt.